Callum asks Claude Code for a dashboard he can send to a teammate. He gets an HTML file in his project folder and no link. His workaround so far has been emailing the file around.

He was expecting a Claude Code artifact, a live page published to a private URL on claude.ai. Two symptoms mean artifacts aren't enabled for the session: Claude responds that it can't publish, or it writes a local HTML file without a link. Callum should check the availability requirements, starting with his plan, since artifacts are offered on Pro, Max, Ultra, Team, and Enterprise, with further conditions on top. A separate signal is this message in the terminal:

```text
Artifacts need a claude.ai login
```

That error means he needs to sign in with a claude.ai login before Claude Code can publish.